**Pricing the next experiment**

Someone considering further latency work on a Claude API workload can see from a measured search's report how large each remaining option is expected to be and what testing it would cost. Those two details accompany each untried lever, each configuration never run and each combination of changes never crossed. They appear whether the eval-based search finished its plan, met its target, reached its held-back budget or time, or was stopped. Together these entries form the report's list of untested items.